The address claude.ai/analytics/code-review opens the analytics dashboard for Claude Code Review. It presents Code Review activity across an organization, covering how many pull requests were reviewed, what has been spent this month, how many review comments were auto-resolved, findings by severity level, and per-repository figures. Dollar amounts there may not match the invoice, so the Anthropic bill remains the place to check exact spend.